**Programmatic versus direct tool calling: illustrative token counts**

Programmatic tool calling, in which the model writes code that calls tools in a sandbox, is compared with direct tool calling in an illustration from the Model Context Protocol (MCP) client best practices. In that comparison, programmatic calling sends a script of roughly 200 tokens to a sandbox, which executes the tool calls and returns a summary of roughly 15 tokens. Direct calling passes every intermediate result through the model, at about 100K+ tokens.